A finance director asks a practical question before approving an AI tool for her office: if a task shrinks from an afternoon to a coffee break, what do people do with the time? One anecdote from Syracuse University speaks to it. In Anthropic's case study, a budget planning officer told Ryan Elstad, Senior Director and Architect for the Data and AI team, that work which had previously taken hours now took minutes with Claude. Elstad recounted his reply: "I asked, 'So did you go home early?'" The officer's answer was, "No, I got more work done." It is a single employee's account, relayed by Elstad, and in it the saved hours went into additional work.